Adspirer Advertising Agent, a plugin in the Claude marketplace, handles both keyword research and campaign work, according to its listing. For keywords, it supplies live CPC (cost per click) and search volume. For campaigns, it can launch and optimize three kinds: PPC (pay-per-click), paid social and retail media. The plugin works from Claude through Adspirer's hosted MCP (Model Context Protocol) server.